Tidying a half-finished Claude API response before sending it back, for example by rewording it or removing blocks, is the wrong way to continue interrupted server-side tool work such as web search or code execution. The server picks up from the point of interruption when the client adds that response, unedited, as its own new assistant message in `messages` and repeats the request. This is the procedure for any response whose `stop_reason` is `"pause_turn"`, the value set when the server's loop hits its iteration limit.